A growth analyst at a language-learning app suspects that a shorter signup flow would bring in more learners, but he is unsure how to phrase the idea, which numbers to track, or how many users the comparison needs. The experimentation skills of the GrowthBook Skills plugin, found in the Claude plugin marketplace, are built for this planning. Their listing says they walk users through designing statistically rigorous A/B tests, comparisons of two versions of a product. The steps run from hypothesis framing and metric selection to sample-size estimation, and the skills then hand off a launchable spec. Those steps match his three open questions in order. With GrowthBook API credentials configured through `/growthbook:gb-setup`, he plans the test with:

```
/growthbook:experiment-design
```